**`vault_ids:` plus `resources:` in one session call (Claude Managed Agents, Ruby)**

`vault_ids:` and `resources:` each deliver a different GitHub credential to a Claude Managed Agents session. `vault_ids:` attaches a vault, a store of credentials, and that vault holds the credential for the GitHub MCP server. `resources:` holds the `github_repository` entry, whose `authorization_token` field is the token for the mounted repository. Both keywords appear in the same Ruby `client.beta.sessions.create` call, next to `agent:`, `environment_id:` and `async_tools:`.

```ruby
session = client.beta.sessions.create(
  agent: agent.id,
  environment_id: environment.id,
  async_tools: {type: "enabled"},
  vault_ids: [vault.id],
  resources: [
    {
      type: "github_repository",
      url: "https://github.com/org/repo",
      mount_path: "/workspace/repo",
      authorization_token: "ghp_your_github_token"
    }
  ]
)
```